Priya maintains a tool server for a logistics company and has heard that the Model Context Protocol (MCP) relaxed its rules on tool schemas. She would rather try working TypeScript than reason from a design text.

The proposal she means is SEP-2106, created 2026-01-06 and now at Final status. It loosens `inputSchema` (a tool's arguments), `outputSchema` (the shape of its result) and `structuredContent` (the result value) to better support JSON Schema 2020-12. Its TypeScript SDK reference implementation demonstrates those looser types and is available in two places:

- the GitHub branch `olaservo/typescript-sdk@sep-834-v1x`
- the npm package `@olaservo/mcp-sdk@1.25.2-sep834.4`

Both names carry "sep834" or "sep-834" although the proposal is numbered 2106; it grew out of GitHub issue #834. SEP-2106 is kept as a historical record, so Priya should check the current MCP specification for authoritative requirements.